An in-house counsel at a shipping company gets a question from the business that touches the law of several countries. He needs an answer he can pass along, and he needs to be able to check the authorities behind it before he does.

Legal research is one of the features in the Claude Marketplace listing for Harvey, a legal AI platform powered by Claude. The listing says that Harvey searches across 500+ legal sources in 60+ jurisdictions and returns "a clear answer with citations your team can verify." Both figures are the listing's own claims, and it does not name the individual sources or jurisdictions. The counsel would run his question through the search, read the answer, and have his team verify the citations that come with it.